**Q: To decide whether a role is exempt, the wage-hour-qa skill only has to look up the federal salary number, right?**

That covers only part of it. According to the wage-hour-qa skill in the employment-legal plugin (anthropics/claude-for-legal), salary thresholds for any exemption need to be verified as current at both the federal and the state level. Its reason is that several states index their thresholds annually and several have tiered thresholds by employer size. For "Is this role exempt?", the skill tells Claude to research the applicable federal and state salary thresholds, confirming current amounts and any employer-size tiers, and also the applicable duties test or tests.